**Briefing: LinkedIn Ads Optimizer – Automations.app**

LinkedIn Ads Optimizer – Automations.app is a plugin in the Claude marketplace, made by Automations.app. Its job is to audit LinkedIn Ads in Campaign Manager.

**Scope.** The plugin's audits cover ten areas: B2B (business-to-business) pipeline, Lead Gen Forms, targeting, creative, objectives, Insight Tag, Conversions API, attribution, budgets and experiments.

**Contents and limits.** The plugin includes 12 skills, which its marketplace listing describes as evidence-first and read-only. The listing states the limit in one sentence: "No account writes, uploads or spend." The plugin therefore examines advertising and reports on it, but it does not alter the account, upload anything or spend money.

**The audit skill.** One of the 12 skills is `linkedin-ads-audit`. It audits LinkedIn Advertising in Campaign Manager and looks at six subjects:

- B2B campaigns
- lead generation
- targeting
- creative
- conversion measurement
- qualified pipeline

**Marketplace details.** The plugin's developer tier is Verified. In the Claude marketplace, Verified plugins come from developers whose identity Anthropic has verified, so the label concerns who the developer is. The plugin appears under three categories: Marketing, APIs and Finances.